Benedict Okafor supervises two paralegals at an employment and contracts practice. One of them hands him a clean timeline that Claude built from the discovery documents in a consulting-fee dispute. The case turns on whether a termination notice came before or after a disputed invoice, and Benedict wonders how far he can lean on the timeline as it stands.

Chronologies that Claude builds call for two specific checks by the lawyer. The first is to verify the temporal relationships, that is, which event came before, after or alongside another. The second is to confirm that no key events are missing.

Benedict compares the notice and the invoice against the original documents to confirm their order, then reads the timeline against his own knowledge of the case to look for gaps. Claude speeds up this review but does not take its place.